**A 1-hour request on a 5-minute conversation: two outcomes**

A 1-hour prompt cache request sent into a conversation cached at 5 minutes behaved differently depending on whether it added a turn, in Anthropic's Messages API test of October 21, 2026 on Claude Fable 5.1, Claude Opus 5.5, Claude Sonnet 5.5 and Claude Haiku 5.5. With a new turn, it read nothing and wrote the entire prompt at the 1-hour price (55 of 55), after which the following 1-hour request read everything (36 of 36). With nothing added, it read the 5-minute entries but left them unextended, and the same request found nothing to read 8 minutes later.